# Worked example: taking `expense-reports` from working copy to validation

A developer has built a Claude plugin named `expense-reports`. It has a skill called `file-expense`, an agent, a remote MCP server listed in `.mcp.json`, and a local MCP server, which is one that the app starts as a command.

She begins in Claude Code, which can load a plugin straight from a working copy:

```
claude --plugin-dir ./expense-reports
```

Inside the session, the skill appears under the plugin's name as `/expense-reports:file-expense`. Typing `/mcp` shows the connection state of the bundled server.

Next she uploads a zip of the plugin to her claude.ai account and goes through the components one at a time. In a chat, she asks Claude which skills it has from plugins. She opens the plugin from her plugins page and connects the remote server under **Connectors**. Because the plugin includes an agent, she also starts a Cowork task to confirm that it loads.

One thing differs from Claude Code: chat never starts the local MCP server. Before debugging, she checks which components each app loads. Local servers load in Claude Code and in Cowork sessions that run on the person's computer, while chat ignores them. The surface is behaving as designed, and she has nothing to fix.

She plans to submit the plugin to Anthropic's directory, so two validation steps remain, in this order. From the folder's parent she runs:

```
claude plugin validate ./expense-reports
```

The command prints `✔ Validation passed` when the manifest and component files parse. She then opens the developer portal at https://claude.ai/directory/manage and selects **Validate**, which runs every validation check.